`docker compose logs --since 2m mcp-proxy`, filtered with `grep`, shows the recent requests handled by `mcp-proxy`, the proxy in the tunnel stack of a Claude Enterprise MCP tunnel on Docker Compose. Use it after a member of the organization asks Claude to call one of the connector's tools as a test.

```bash
docker compose logs --since 2m mcp-proxy | grep "request completed"
```

Run it within 2 minutes of the test tool call, because `--since 2m` limits the output to that window.